**A subtitle pipeline spread across several models**

A video studio runs captions through three stages: a quick language check, a translation and a final review. Each stage calls a different Claude model, and one script hasn't changed its model in a long while. The team wants every stage to return data in a fixed shape and needs to know which stages can.

Structured outputs in the Claude API, meaning JSON outputs (`output_config.format`) and strict tool use (`strict: true`), are supported on these models:

- Claude Opus 5.6, Opus 5.5, Opus 5 and Opus 4.8
- Claude Sonnet 5.6, Sonnet 5.5 and Sonnet 5
- Claude Haiku 5.5 and Haiku 4.5
- the earlier Claude Opus 4.7, Opus 4.6, Opus 4.5 and Sonnet 4.6

A pipeline that checks with Claude Haiku 4.5, translates with Claude Sonnet 4.6 and reviews with Claude Opus 5.6 can therefore use schemas at all three stages without swapping a model.